**We run self-hosted Claude Managed Agents on a release that's a few versions behind, and something broke today. Should I dig into the bug on this version or update first?**

Update first. Troubleshooting self-hosted Claude Managed Agents begins with confirming that you're on the latest release, so get current before you spend time chasing the problem on an older version.

One exception matters: this step doesn't apply while you're partway through an upgrade or a rollback. If today's breakage happened in the middle of either one, skip the version check and work on that failure directly, starting with the migration log and the server log.